A product manager inherits a presentation from a colleague and has to add three slides before a review. The new slides should use the same lettering as the rest, but he does not know which typeface goes on titles and which goes on paragraphs.

The colleague's note says the deck follows Tech Innovation, a theme from the theme-factory skill in Anthropic's anthropics/skills GitHub repository. That theme names two fonts in its typography:

- Headers: DejaVu Sans Bold
- Body text: DejaVu Sans

He sets each new slide's heading in DejaVu Sans Bold and the running text beneath it in DejaVu Sans. Since those are the fonts the theme specifies, the added slides match the existing ones. The definition is in `skills/theme-factory/themes/tech-innovation.md`, alongside the theme's color palette.